**Our internal .NET tool has to walk through all the people in our Anthropic org, however many pages that takes. Which C# method keeps fetching?**

`Paginate()` does. In the Anthropic C# SDK, the Admin API call that lists organization members is:

```csharp
client.Beta.Organization.Users.List(new() { Limit = 10 })
```

Keep the page it returns in a variable named `page`, then iterate with an asynchronous loop:

```csharp
await foreach (var u in page.Paginate())
{
    // handle one member
}
```

That `await foreach` auto-pages: when one page of members runs out, the SDK fetches the next without any bookkeeping on your side. C# uses PascalCase names (`Beta`, `Organization`, `Users`, `List`, `Limit`). The Admin API is in SDK releases from August 26, 2026 on, and an Admin API key (`sk-ant-admin...`) in `ANTHROPIC_API_KEY` is read automatically.